On Windows, a TLS-inspecting corporate proxy can break a Claude Code install from PowerShell with certificate errors unless the proxy's CA certificate is in the Windows certificate store. When it is absent, your IT team is the one to ask about adding it, and that should happen before you install. The store matters because .NET checks TLS certificates against it, and .NET handles the downloads for the PowerShell installer:

```powershell
irm https://claude.ai/install.ps1 | iex
```